After each quarterly review, the regional managers at Kenji's company ask for the same thing: a version of the charts that they can change. Kenji, who prepares the report, has been rebuilding each graph in a separate workbook so that colleagues have something they can adjust.

Claude.ai can produce that second file alongside the report. A user who asks Claude for a sales report document can also request a companion spreadsheet, a workbook with editable charts and visualizations that refer to the data in the document.

Kenji first has Claude create the Q4 report from his connected CRM. He then asks, "Also create a companion spreadsheet with editable charts based on the data in this report." Executives read the finished document, and the regional managers work with the editable charts in the spreadsheet.